**An agent that should read only a product's own documentation site**

Picture a support agent built on Claude Managed Agents that ought to search and fetch from one documentation domain. Since August 19, 2026, that limit could be expressed with `allowed_domains`, or the reverse with `blocked_domains`, placed on the `web_fetch` or `web_search` entry in the `configs` array of `agent_toolset_20260401`. The entry's `name` identified it, and `type` was optional. Older requests carrying nothing beyond `name`, `enabled`, and `permission_policy` did not break.